**Q: Our professor never completed the Illinois bands file. I assume `/legal-clinic:deadlines` still checks my dates against the hints in it?**

That assumption is mistaken. In the Claude for Law School Clinics plugin (the `legal-clinic` plugin in Anthropic's claude-for-legal repository), the Illinois plausibility-bands file holds the typical deadline ranges used for plausibility checks, and it ships as a placeholder. Until a supervisor fills it in, the check is effectively off, and every entry that the `/legal-clinic:deadlines` skill accepts carries this flag:

```
warnings: no-plausibility-band
```

An accepted Illinois entry showing that warning has therefore not had an effective plausibility check. The supervisor needs to complete the ranges and citations in `legal-clinic/references/plausibility-bands/IL.md` before anyone relies on the check for Illinois matters.